Grace's volunteer coordination app behaves unpredictably during video calls on Android. Sometimes one action triggers the same notification three times, and sometimes an expected update never arrives. She cannot find a pattern.

The fast decision tree in the Meeting SDK Android runbook, which belongs to the partner-built Zoom plugin for Claude, has an entry for random event behavior. It points to listeners, the code registered to receive events, that were "attached multiple times or detached too early."

Grace should trace where each listener is added and where it is removed. Elsewhere the runbook places the registration of event handlers in the first lifecycle step, together with SDK initialization, and says to remove listeners and subscriptions during component or app teardown. She checks that no listener is attached more than once and that none is detached while still needed.